`IMeetingRecordingController` is the Meeting SDK interface through which the Zoom plugin's Meeting SDK Bot (Linux) guide, in anthropics/knowledge-work-plugins, tries its recording methods in a fixed order. Raw recording, which gives the bot access to raw audio and video streams, comes first. Local recording is the first fallback and cloud recording the second. If none succeeds, the bot logs an error:

```cpp
cerr << "[RECORDING] All recording methods failed" << endl;
```